A legal portal with 1.3 million monthly visitors, LawTalk, and a legal information service, Big Case, were both named in a plan to bring Claude to more legal products in South Korea. Anthropic's case study presents this as a planned extension following the AI legal assistant SuperLawyer. The company behind all three products, and behind the view that AI is key to democratizing legal services in the country, is Law&Company.